The Content Mapping Reference (`slide-templates.md`) belongs to the pitch-deck skill of the Pitch Agent plugin in Anthropic's financial-services repository. For cases where a pitch deck template uses different terminology from the data being mapped into it, the reference sets a four-step resolution process. First, identify the template term and the term used in the input data. Second, confirm that the two refer to the same concept. Third, use the template's terminology in the output. Fourth, add a footnote if clarification is needed.